The `/claude-security` menu of the Claude Security plugin for Claude Code opens with a Python warning when `python3` 3.9 or later isn't available on your `PATH`. The warning takes one of two forms. When the plugin can't find `python3` at all, the menu says that Claude Security won't work until one is installed. When the first `python3` on your `PATH` is older than 3.9, the warning names the version that it found.